**Q: My handler for Claude batch results covers successes and errors. What should the `"expired"` branch do?**

It should queue the request for resubmission. In the Message Batches API, a result whose `result.result.type` is `"expired"` means that the request needs to be submitted again. With the Anthropic Python SDK, collect the `custom_id` values, which are the identifiers you gave the original requests:

```python
to_resubmit = []
for result in client.messages.batches.results(message_batch.id):
    if result.result.type == "expired":
        to_resubmit.append(result.custom_id)
```

Here `client` is an `anthropic.Anthropic()` instance and `message_batch` is the batch being read. Look up your original request for each collected ID and send those requests again, for example in a new batch through `client.messages.batches.create`.